**Developers on my team ask open-ended architecture questions, and I don't want Claude starting an implementation in response. Can I make it wait for a clear go-ahead?**

Yes, this is steerable by prompt on current Claude models, including Claude 4.6 and later. To make Claude more hesitant by default, so that it takes action only on request, use a prompt like this:

```text
<do_not_act_before_instructions>
Do not jump into implementation or change files unless clearly instructed to make
changes. When the user's intent is ambiguous, default to providing information, doing
research, and providing recommendations rather than taking action. Only proceed with
edits, modifications, or implementations when the user explicitly requests them.
</do_not_act_before_instructions>
```

An ambiguous architecture question is then steered toward information, research, and recommendations. Edits are reserved for the moment a developer explicitly asks for them.